Marcus belongs to three error-tracking organizations through his agency work. When he asks Claude Code to get an auto-fix project running, he doesn't want it wired to the wrong client or built on guessed API fields.

The CLAUDE.md of the Sentry autofix quickstart (anthropics/claude-quickstarts) gives Claude Code instructions for setup and debugging requests. Claude is to invoke `/claude-api` first, which loads the Managed Agents API reference, and treat it as the source of truth for any SDK call it writes or edits instead of guessing field names. Next, it is to use the Sentry plugin, which `./start.sh` installs, to list the organizations and projects Marcus can access and ask him to pick the target; it is never to pick a project for him. If the plugin's `sentry` MCP server is not authenticated, Claude is to ask Marcus to run `/mcp` and sign in.